# Design note: the stages of a full Claude Tag policy audit

An audit that checks every Slack channel against policy gathers two kinds of data through the Claude Tag API (beta, Claude Enterprise organizations only), joins them, and finishes with a manual check.

**Settings inventory.** The audit starts with List Slack Workspaces, called with `include_inherited` set to `true`. For every workspace returned, it calls List Slack Channels with the same option. The workspace is identified in that call by Slack's ID, found at `slack.workspace_id`, and never by the `slws_` ID. That field appears as `slack.workspaceId` in Java, `slack.workspaceID` in PHP and `Slack.WorkspaceID` in C# and Go. Organizations with a connected Slack Enterprise Grid also list the channels kept under the Grid's ID. Each list is read through its last page.

**Access inventory.** Bundles are named sets of access, such as connectors and repositories. The audit calls List Bundles and then lists the targets, or attachments, of each one. A target has a `btgt_` ID and is one of two types: `slack_channel`, carrying an `slch_` value in `slack_channel_id`, or `slack_workspace`, carrying an `slws_` value in `slack_workspace_id`.

**Join.** An `slch_` ID maps to one channel from the settings inventory. An `slws_` ID maps to a workspace and to that workspace's channels, since a workspace attachment covers them.

**Manual check.** Targets do not reveal all of Claude's access, and the lists omit some channels. An admin reviews claude.ai for whatever the API left out.

**Findings.** The last stage flags settings and access that policy forbids. Typical findings are a channel that was never approved but has Claude turned on, and a guest policy set to `allow`.